To check the posture of porting dead code 1:1, the stress test in run1-toml needed a file that actually held dead code. In this first dogfood of Anthropic's code-migration kit, which migrated toml 0.10.2 from Python to TypeScript, encoder.py supplied two such branches. Line 87 held a guard for Python 2, and line 260 held a list branch that could never be reached.